Whether anything happens during the stream decides how C# code should consume a Claude API response. A nightly report generator that uses only the end result can await `client.Messages.CreateStreaming(parameters).Aggregate()`. A terminal tool that writes text as it comes needs the events as well, so it collects them while reading:

```csharp
var aggregator = new MessageContentAggregator();
await foreach (RawMessageStreamEvent streamEvent in client.Messages.CreateStreaming(parameters).CollectAsync(aggregator))
{
    // handle each event
}
Message message = aggregator.Message();
```

Looping first and then calling `.Aggregate()` on that stream makes a second pass, which means a second request. The SDK expects one choice per stream.